**Attaching a validated key to a workspace**

The last and irreversible step of customer-managed encryption key (CMEK) setup with the Claude Platform Admin API links the validated key to a workspace. It is performed as an update to the workspace. Supply the `wrkspc_`-prefixed workspace ID in place of `<workspace-id>` and the registered key's `ekey_` ID, then confirm the result in the response. In the Python SDK, the key's ID is both sent and returned as `external_key_id`.

```python
client = anthropic.Anthropic()

updated = client.organization.workspaces.update(
    "<workspace-id>",
    external_key_id="ekey_<id>",
)
print(updated.id, updated.external_key_id)
```